A long edge of 2576 pixels and a total of 3.75 megapixels are the computer use screenshot limits for Claude Opus 4.7; the Claude 4.6 family gets 1568 pixels and 1.15 megapixels. Images over either limit are downscaled internally by the API. In Anthropic's computer and browser use best practices article of May 13, 2026, these limits are held in two Python constants, `MAX_LONG_EDGE` and `MAX_PIXELS`, whose assigned values are the 4.6 family figures:

```python
MAX_LONG_EDGE = 1568      # 2576 for Opus 4.7
MAX_PIXELS = 1_150_000    # 3.75MP for Opus 4.7
```